**Memo to the product team: where to get your Claude Opus 5.6 answers**

Three requests reached engineering this week, and each has a direct answer.

**Marta wants safety results for the launch deck.** She forwarded the announcement at https://www.anthropic.com/claude-opus-5-6-and-sonnet-5-6 and asked whether to cite it. That link is the launch post. The document for safety evaluations and deployment decisions about Claude Opus 5.6 is the system card, a separate publication on anthropic.com: https://www.anthropic.com/document/claude-opus-5-6-sonnet-5-6-system-card. Cite the system card for those claims.

**Dev wants to know what instructions the model has on claude.ai.** He tested prompts there and wondered what sits in front of his messages. Claude Opus 5.6 runs with a system prompt, meaning standing instructions supplied before the conversation, on claude.ai and in the Claude apps. Its text is public. The Claude Platform release notes carry it under system prompts, at https://platform.claude.com/docs/en/release-notes/system-prompts/claude-opus-5-6. Dev should read it alongside his test transcripts.

**Ines wants a settings screen that shows each model's limits.** Her mockup has the Claude Opus 5.6 figures typed in: a 1M-token context window and 128K tokens of maximum output. Those numbers are right for `claude-opus-5-6`, but the screen will cover more than one model. Engineering proposes to use the Models API, which is how code looks up what a Claude model supports and what its limits are. The reference for its list endpoint is https://platform.claude.com/docs/en/api/models/list, and we will check it to see which items on the mockup it can fill.